**Q: My TypeScript Agent SDK app imports `ArtifactInput` without trouble, but Claude never publishes anything. I authenticate with an API key. What am I missing?**

An exported type doesn't mean an available tool. The `Artifact` tool is off by default in Agent SDK sessions. Publishing also requires every condition in the artifacts availability table, and sessions authenticated with an API key don't meet those conditions, so your setup can't publish.

Where the tool is usable, it does two jobs: it publishes a local `.html` or `.md` file as a hosted artifact page, or it lists the user's published artifacts. A call publishes when `action` is `"publish"` or left out, and `file_path` is then required:

```json
{ "action": "publish", "file_path": "report.html" }
```